One repair, one new measurement: that is the rhythm Claude Code follows when it removes history edits that invalidate `thinking` blocks in a Claude Messages API integration. The replacement code is not improvised, since each edit is matched to a pattern in the guide "Change tools or instructions without failing the prefix check". At the end you receive before and after counts, with every cause listed alongside its change. The repairs are the Fix step and the summary is the Report step of `/claude-api preserved-thinking-migration` in the `claude-api` skill.